**Uplift, transform and reimagine: how the certificate differs**

Anthropic's September 2026 guide to AI-driven code modernization distinguishes three kinds of project. An uplift is a same-stack version bump, a transform is a cross-stack rewrite that keeps behavior fixed, and a reimagine is a greenfield rebuild with modified behavior. Each needs a certificate, the conditions a change must meet to count as correct, but the thing it checks against differs.

| Type | Checked against | Main evidence |
|---|---|---|
| Uplift | The original codebase | The original test suite can be the core |
| Transform | The original codebase | Production traffic replay, differential testing between old and new, a prod-parallel deployment |
| Reimagine | The behavioral spec | Tests written from the spec, independent adversarial reviews by Claude that check each change against the spec, differential checks where old behavior is kept |

The difference shows in the test-based conditions that certificates usually draw from. Authors Jonah Ezekiel and Lexie Tonelli list four: a passing original test suite, passing Claude-authored tests written during the modernization, coverage that meets an agreed threshold, and performance benchmarks inside an agreed bound. The first of these can anchor an uplift. In a transform the original suite rarely runs on the new stack, which is why replay, differential testing and the parallel deployment do most of the work.

According to the guide, reimagine is the hardest case. A spec is less objective than an existing system to diff against, so more model judgment is involved and outcomes can be more variable. Teams should expect to revise a reimagine certificate as the spec is clarified, because gaps in the spec show up there first.